# Troubleshooting: "has sessions attached to it that this API cannot delete"

**Symptom.** A Compliance API call to `DELETE /v1/compliance/apps/projects/{project_id}` on a project in the new projects experience returns HTTP 409 with type `invalid_request_error`:

```text
The "chan_01Hq7ZkXw3Tn5vB8mRc2LdPy" project was not deleted as it has sessions attached to it that this API cannot delete.
```

**Possible causes.** Any one of these is enough:

* The project contains a session that the endpoint is unable to delete. A thread connected to the owner's computer is one example, and a thread session owned or started by another user is a second.
* One of the chats is connected to the owner's computer.
* The project's session count is above 5,000.

**State after the error.** The failed call removed nothing. If an earlier request for the same project had already deleted some sessions, those remain deleted.

**What does not help.** Sending the request again produces the identical response for as long as the cause is present.

**Resolution.** When the blocker is a thread connected to the owner's computer, the owner has three options: disconnect the computer from the thread in Claude, resolve the thread, or delete the thread. After one of those steps, resend the delete. In most cases the owner can alternatively delete the project in Claude, though that route can also leave some sessions behind. Should both routes fail, contact your Anthropic representative and supply the `request-id` response header.

**A nearby failure.** Project and file deletes in the new projects experience can also exhaust a separate delete budget for the parent organization. That case arrives as HTTP 429 with type `rate_limit_error`, and it calls for waiting and retrying.